**What does the JFrog plugin for Claude Code integrate, and does it reach all of JFrog or just one product?**

The plugin integrates two things from JFrog: JFrog Platform Skills and MCP tools. Its marketplace listing describes the authentication for them as simple. On scope, JFrog's claim in that listing is that the plugin provides "reliable, native access to the entire JFrog Platform," so it is presented as covering the whole platform and not a single product. The listing names Artifactory for artifacts and the JFrog AI Catalog for control of the MCP tools that an agent uses.